Interleaved thinking on Claude Platform is eligible for zero data retention, abbreviated ZDR. The feature lets Claude reason about a tool result before it makes its next tool call or answers. Its ZDR eligibility is not unconditional: restrictions apply to Covered Models, so the eligibility should be read together with those restrictions for the model in use.